**Why a user profile shows `external_id` instead of `reference_id`**

A Claude API user profile response (beta `BetaUserProfile`) that has a top-level `external_id` and lacks the `external_user_details` object is in a legacy shape. That `external_id` is the value otherwise returned as `reference_id`, the platform's own reference for its customer. If `external_user_onboarded_at` is there too, it stands for `onboarded_at`, the time the customer opened an account with the platform, and the request used the `user-profiles-2026-08-18` beta header. The other header that produces the legacy shape is `user-profiles-2026-03-24`.